Tomás maintains internal developer tools and wants a simple way to tell which Zoom product a typed question is about. He also wants to know whether capitalization would break the matching.

The `zoom-general` skill in the partner-built Zoom plugin for Claude (Anthropic's knowledge-work-plugins repository) includes a minimal TypeScript routing implementation. Its `detectSignals` function lowercases the query, so case makes no difference, and then checks whether the text contains any keyword from six lists:

```ts
const hasAny = (q: string, words: string[]) => words.some((w) => q.includes(w));

function detectSignals(rawQuery: string) {
  const q = rawQuery.toLowerCase();
  return {
    meetingCustomUi: hasAny(q, ['zoom meeting', 'custom ui', 'component view', 'embed meeting']),
    customVideo: hasAny(q, ['video sdk', 'custom video session', 'peer-video-state-change']),
    restApi: hasAny(q, ['rest api', '/v2/', 'create meeting', 'list users', 's2s oauth']),
    webhooks: hasAny(q, ['webhook', 'x-zm-signature', 'event subscription', 'crc']),
    oauth: hasAny(q, ['oauth', 'pkce', 'token refresh', 'account_credentials']),
    mcp: hasAny(q, ['zoom mcp', 'agentic retrieval', 'tools/list', 'semantic meeting search']),
  };
}
```

The six signals are a custom meeting UI, custom video, REST, webhooks, OAuth and MCP. One query can raise several: "s2s oauth" sets both `restApi` and `oauth`.